Within Anthropic's claude-for-legal corporate-legal plugin, `diligence-issue-extraction` supplies material to three other skills after it reviews a deal's data room. Its aggregated findings go to `deal-team-summary`, which uses them for the deal team brief. Its contract-level extractions go to `material-contract-schedule` for the disclosure schedule. Any finding that implies a discrete action before closing is sent to `closing-checklist`, where it becomes a checklist item.